**`content` in Update a Memory**

`content` is an optional body parameter, typed as string or null, on the Claude API's beta Update a Memory endpoint (`POST /v1/memory_stores/{memory_store_id}/memories/{memory_id}`). It carries the new UTF-8 text for the memory, which is a text document in a memory store. The maximum size is 100 kB, meaning 102,400 bytes. When `content` is omitted, the stored text is left as it is, as in an update that only renames the memory.

```json
{"content": "The team deploys on Tuesdays."}
```